During a pub-quiz night, round six of a trivia-host app is answered by the backup model. The developer, who runs the same app in several workspaces, wants to know whether later rounds will now be steered to that backup.

The behavior in question is sticky routing, part of server-side fallback on the Claude API. After a request falls back, it might send later create requests that include `fallbacks` for the same conversation straight to the fallback model for about an hour. On message threads (beta header `message-threads-2026-08-12`), only a create request or a request without `thread` can start it. Round six was a continue request, with `"type": "continue"` in `thread`. Such requests neither start sticky routing nor use it. The create request that must follow could start it if it falls back too. In an organization or workspace with zero data retention or customer-managed encryption keys, sticky routing doesn't apply at all.